The Zoom Chatbot API operates at the bot level, as described by the API reference in the team-chat skill of the Zoom plugin. That partner-built Claude plugin, kept in Anthropic's knowledge-work-plugins GitHub repository, lists a single Chatbot API endpoint, labeled "Send bot message":

```
POST /v2/im/chat/messages
```

The same file treats the Team Chat API separately, as the user-level API with its own endpoint for sending messages.